After installing the Zoom plugin from anthropics/knowledge-work-plugins, a freelance app builder wants help adding live captions to a Flutter video app and asks how the relevant guidance gets called up.

The skill he needs is zoom-video-sdk-flutter, and its front matter marks it `user-invocable: false`. It lists trigger phrases for the topics it handles:

```yaml
user-invocable: false
triggers:
  - video sdk flutter
  - zoom flutter video sdk
  - flutter video session
  - flutter_zoom_videosdk
  - zoom custom video flutter
  - flutter live transcription zoom
```

There are six phrases in all. The last one, "flutter live transcription zoom", matches his captioning work, while "flutter_zoom_videosdk" is the name of the Flutter package that the skill covers.